Interceptors and Middleware is the MCP Enterprise Interest Group's scope area for request/response interception in Model Context Protocol (MCP) pipelines. The group explores use cases for such interception, including redaction of personally identifiable information (PII), compliance validation, content filtering and hallucination detection. The requirements it gathers may inform future specification work on middleware patterns.